The Autodesk Product Help MCP Server, according to its listing on the Claude marketplace, gives AI agents a direct connection to Autodesk's official product documentation. The listing claims this connection enables "accurate, real-time answers across 110+ products." The server is the basis of the Autodesk Product Help plugin offered at claude.com.